Which repository, which directory, which branch and which credential: a Claude Managed Agents session that works on GitHub code is told all four at creation. The repository address is `url`, the directory it is mounted at is `mount_path`, the branch is chosen in `checkout`, and the token from `os.environ["GITHUB_TOKEN"]` is passed as `authorization_token`. These fields make up a `github_repository` resource, shown here in Python with an existing `agent` and `environment`:

```python
import os

session = client.beta.sessions.create(
    agent={"type": "agent", "id": agent.id, "version": agent.version},
    environment_id=environment.id,
    resources=[
        {
            "type": "github_repository",
            "url": "https://github.com/owner/repo",
            "mount_path": "/workspace/repo",
            "authorization_token": os.environ["GITHUB_TOKEN"],
            "checkout": {"type": "branch", "name": "main"},
        }
    ],
)
```